A film-location scouting service is drawing up its design: one small process watches for jobs, and every job gets a disposable container in which the agent can use remembered notes about past shoots. The open question is which program goes where.

In the sandbox-per-session pattern of self-hosted Claude Managed Agents, polling stays on the host, through `ant beta:worker poll --on-work` or the SDK poller. The per-session image is built around the SDK worker instead of `ant beta:worker run`, because the `ant` CLI worker doesn't mount memory stores. Its entrypoint, in Python, TypeScript or Go, constructs `EnvironmentWorker` and calls `handle_item()` (`handleItem()`, `HandleItem()`), which services one already-claimed work item without polling.

The image needs a writable `/mnt/memory`, and the container needs the per-session `ANTHROPIC_WORK_SECRET`. Self-hosted memory stores are not available on Claude Platform on AWS or Claude Models on Google Cloud (Anthropic managed).